The replies that Claude returns to Elena's bookkeeping app are short, yet the output count on each response looks larger than the visible text. She wants to know which number she pays for and where the rest went.

In the `BetaUsage` object of the Claude beta Messages API, `output_tokens` is the inclusive, authoritative total used for billing, so her cost calculation should rest on it. The companion field `output_tokens_details`, a `BetaOutputTokensDetails` object or null, breaks the output tokens down by category. It is a read-only decomposition meant for observability. It can show, for example, how many of the billed output tokens were spent on internal reasoning that may have been summarized before being returned to her.

Because `output_tokens` is inclusive, Elena should not add the breakdown on top of it. She reads the breakdown only to see how the total divides.